**The agent proxy and network secrets**

Anthropic's agent proxy is the component that adds network secrets (API keys or tokens stored on a Claude Code cloud environment) to outgoing requests. It attaches a secret when the request's host matches a host listed on that secret, apart from certain requests that never get one, such as those to GitHub or `api.anthropic.com`. A secret covers the environment's sessions regardless of who started them. Only Anthropic-hosted environments have network secrets; self-hosted ones don't.